**Failure and caching at sec-default's `tool.offer` hook**

The `tool.offer` hook of Claude Code's sec-default mod fails closed. With no policy to read, or if the hook fails before it passes the tool on, every tool continues past the user tier, the tier that holds a person's installed plugins. The hook reads policy through the memo, and a loop holds each answer until a mod has it ask again:

```
$.ui.invalidate("tool.offer")
```

That call runs the hook just as the first ask did.